An operations lead at a company that stakes tokens has a short list for TRES Finance: get pivot tables showing, track staking rewards, move a scheduled report to another time, and add an exchange. She does not know where each item belongs.

The tres-settings-management skill in the TRES Finance plugin for Claude Code groups settings into ten categories, and four of them match her list. Dashboard & Features controls which UI features are enabled (pivot tables, vesting, payments, multi-entity). Staking covers staking rewards tracking and position management. Reports covers scheduled report timing, format and content. Platform Collection controls which blockchains and exchanges are enabled, with their sync boundaries and filters.

A fifth category, Reconciliation, covers cross-org and subsystem reconciliation behavior. The skill tells Claude to offer the categories with plain-language explanations when a user asks to see settings without specifics.